A Claude API response that ends with `stop_reason: "tool_use"` and a call to `get_weather` asks the application to execute that tool and send back a `tool_result`. The handling is the same when `get_weather` was defined with `defer_loading: true`, so that it was absent from Claude's initial context and had to be discovered first. On Claude 4.5 and later models, that discovery step is performed through the tool search tool, and ordinary tool call handling follows it.